Reaching HashiCorp Vault from a self-hosted Claude Managed Agents server (`secret_store.type: hashicorp_vault`) takes an `https://` URL, supplied in the required `secret_store.address`. The names of secrets that the server creates begin with text that must end in `/`, set in the required `secret_store.prefix`. To give the server the certificate authority that signed Vault's certificate, point `secret_store.ca_cert_file` at a PEM file containing it. On Vault Enterprise, the namespace that contains the mount and the login method goes in `secret_store.namespace`. The server uses the KV version 2 secrets engine at `secret` unless `secret_store.mount` names a different path.